**Two stages of an eval system for a slide-generation agent: a comparison**

The Code w/ Claude 2026 session "Evals for taste: Hill-climbing a slide-generation agent" has a short description that covers two stages in the life of one evaluation (eval) system, a setup for testing how well an agent performs. Every claim below comes from that session description, which puts both stages in the past tense.

| | First stage | Later stage |
|---|---|---|
| Form | A rubric-driven, replayable eval system | A development flywheel |
| What real users supplied | Real user projects, from which the system was built | Real user dissatisfaction signals, which powered the flywheel |
| Stated output | Quality, cost, latency, error and token signals | No separate output is listed |
| Stated timing | Under 6 hours per model change | No timing is given |

In the first stage, the system relied on a rubric, which is a set of criteria for judging work, and it could be replayed. When the model changed, signals on quality, cost, latency, errors and tokens arrived in less than 6 hours, by the description's account.

The later stage grew out of the first. The description says that the eval system evolved into a "dev flywheel", a development cycle that keeps itself turning, and it names dissatisfaction signals from real users as the thing that powered it.